**The `RISKY` pattern for a Claude Code confirmation hook**

`RISKY` is a JavaScript regular expression used in a Claude Code mod's `tool.call` hook, matched to the Bash and Monitor tools, to pick the commands that need the user's confirmation. It matches `rm -r`, `rm -rf`, `git reset --hard`, and `git push` with `--force`. Other spellings slip past it, `git push -f` among them.

```javascript
const RISKY = /\brm\s+-rf?\b|\bgit\s+reset\s+--hard\b|\bgit\s+push\b.*--force/
```